**Does it matter which address I install the Anthropic Terraform provider from?**

*I came across a configuration that pointed `source` at a differently named address for an Anthropic provider. A provider is a provider, right?*

It matters, and the reason is your credentials. The Anthropic Terraform provider (beta) has exactly one official source address, `anthropics/anthropic`. A provider runs with access to your Anthropic credentials, so one installed from any other address could read them.

Check the `required_providers` entry before running `terraform init`. It should look like this:

```hcl
terraform {
  required_providers {
    anthropic = {
      source = "anthropics/anthropic"
    }
  }
}
```

If the configuration you found lists anything else as `source`, it is not the official provider, however similar the name looks.